**We run an evaluation suite against a Claude Managed Agents agent while a colleague keeps tweaking its prompt. How do I make sure every run uses the same config?**

Pin the sessions to a version. Each update that changes an agent creates a new immutable version, and a session can name the one it wants. In `POST /v1/sessions`, pass `agent` in its object form:

```
{type: "agent", id, version}
```

The string shorthand, such as `agent: "agent_abc123"`, uses the latest version, so it would pick up your colleague's edits on the next run. Store `agent.version` alongside `agent.id` when you create the agent so that you have a value to pin. Sessions already running keep the version they were pinned to at creation.